An analyst at a logistics firm, Daniel, uses Claude to pull shipment details out of messy carrier emails. He has four complaints: rare email types get mishandled, the JSON comes back in varying layouts, the notes field sounds too chatty, and vague delivery dates are treated inconsistently.

All four match situations where examples in the prompt, meaning sample input/output pairs given to Claude, are particularly useful:

- Capturing corner cases or edge scenarios, such as his rare email types.
- Defining complex output formats, such as a specific JSON structure.
- Showing the exact style or tone wanted, such as a terse notes field.
- Demonstrating how to handle ambiguous inputs, such as "sometime next week".

Daniel adds a pair for each problem, placing the email in `<sample_input>` tags and the exact JSON he wants in `<ideal_output>` tags.